Context degradation, in which more context makes an AI model's answers worse, is not limited to one kind of input. Information in the middle gets lost in long conversations, in pasted documents, and in context windows filled to the brim, much as the middle words of a memorized list vanish for a person. When working with Claude, the fix is to structure context more smartly, not to add more of it.